Running `ant auth status` tells you which source supplied the Claude API credential, out of the tiers in the Anthropic SDK's credential precedence chain, where the first source to yield a credential wins.

```bash
ant auth status
```

Run this CLI command from inside the workload to see whether a static API key or Workload Identity Federation (short-lived tokens exchanged from an identity provider's JWT) is in use. Inspecting the SDK's debug logs is an alternative way to check the same thing.